**Q: A blog post showed one credential for Claude's Usage and Cost Analytics API. Surely that works for any account?**

Don't count on it. Credentials for the Claude Platform Usage and Cost Analytics API are documented for each organization type and each platform, so the blog's setup may describe a different case from yours. Identify your organization type and the platform you use Claude on, then find that combination at `https://platform.claude.com/docs/en/manage-claude/usage-cost-analytics-api.md`. The API also uses a beta header, so check that your request carries it. If you have scripts written against the legacy reports, the same page includes a migration table for moving from those reports to this API.